**Describing the JSON shape a Python agent should return**

Before a Python Claude Agent SDK agent can return validated JSON, the developer has to state which fields and types the result contains. That statement is the schema for the SDK's structured outputs feature. Anthropic's agent-sdk-workshop writes it with ordinary Python tools and offers two choices: a standard dataclass, marked with the `@dataclass` decorator, or a TypedDict. Its account-intelligence example, `AccountBriefing`, is a dataclass.